**Decision guide: does preserved thinking affect your use of Claude?**

Preserved thinking is a check in the Messages API. A thinking block is the encrypted record of Claude's reasoning, which API users send back on each turn. Where the check is enforced, a request returns an error if the system prompt, tools, or messages preceding an earlier thinking block have been modified. Three questions settle whether it reaches you.

**1. Do you call the API yourself?**
If you work in Claude Code, Claude Cowork, or Claude.ai, stop here. Those products manage thinking blocks on your behalf, and you have nothing to change.

**2. Which model do you call?**
With Claude Mythos 5.2 or Claude Fable 5.2, preserved thinking applies to every API account, old or new. With Claude Fable 5.1, Claude Opus 5.5, Claude Sonnet 5.5, or Claude Haiku 5.5, go on to the third question.

**3. When was the account created?**
For Claude Fable 5.1, Claude Opus 5.5, Claude Sonnet 5.5, and Claude Haiku 5.5, the dividing line is August 31, 2026 at 00:00 UTC. An account created on or after that moment is subject to preserved thinking, and one created earlier is not.

"Account" here covers a Claude Platform organization, an Amazon Bedrock account, a Google Cloud Vertex AI project, or a Microsoft Foundry project.

If the check applies to you, review any code that rewrites earlier turns mid-conversation, such as context compaction, injected system reminders, or tool changes during a session. You can opt to have affected thinking blocks dropped so that the request goes through, but this can significantly increase output tokens and is meant as a stopgap.